**Paying executor rates for most tokens**

Running a top-tier Claude model from start to finish means every token is generated by that model. An alternative has a cheaper executor model produce the bulk of the output and consult the high-intelligence model for guidance, which brings quality near that of the stronger model working solo. Expect a smaller gain when the executor is already almost as capable as the model advising it. Since results are task-dependent, test with your real workload. The Claude API feature that offers this tradeoff is the advisor tool, currently in beta.